A restaurant point-of-sale vendor stopped using Anthropic's access reporting last spring and now plans to turn it back on. The developer assumes that a fresh record will begin at zero and drafts a script to wipe the stored verification state.

The assumption is wrong for the Access Transparency transparency log (beta), the append-only signed record of an organization's Access Transparency events. Leaving Access Transparency deleted nothing. Throughout the gap the log remained readable through the same endpoints under `https://api.anthropic.com/v1/compliance/transparency_log/`, and it was not answered with the `404` used when a key has no log to read.

When Access Transparency is enabled again, the same log continues. The vendor should keep its saved checkpoint, the last signed statement of the log that it verified.